The IT lead at an architecture firm rolls out Claude Enterprise and sketches a plan with one Google Cloud KMS key for the design department and another for finance.

Claude Enterprise doesn't divide things that way. Customer-managed encryption keys (CMEK), which protect Claude data with a key from the customer's own cloud account, apply to the whole organization there, and only one key can be added. An Owner or Primary Owner adds it on the **Data and privacy** page under **Organization settings** in claude.ai.

The scope is different on Claude Platform, where an Organization Admin adds a key in the Claude Console and then attaches it to a chosen workspace on the Data retention page. The firm's plan therefore becomes a single key for everyone. It can't be removed or replaced once added, so that key has to be one the firm intends to keep.